**Testing one job description against its config**

Take the job "look up current release notes online, update our repo, and open a PR" for Claude Managed Agents. "Look up online" requires `web_search` or `web_fetch` set to `enabled: true`, and the environment's networking must let the agent reach those sites. "Our repo" requires a mount, as would any file or dataset mentioned. "Open a PR" requires the GitHub MCP server, since the mount alone won't do it. The mount and the MCP server each need a credential, and there has to be a checkable definition of done. Working through a job this way is the viability check.